Four people on a FinOps team adjust spending caps on a Claude apps gateway, and they pass a single secret around to do it. Their manager, Adaeze, wants each of them to use their normal company sign-in instead.

The `admin_groups` field in the `admin` block of `gateway.yaml` handles human administrators. It lists group names from the identity provider (IdP). When the `groups` claim of a person's gateway JWT, the token the gateway issues for them, includes a listed group, that person has full read and write admin access with no API key.

```yaml
admin:
  admin_groups: [platform-finops]
```

Their actions audit as `oidc:<sub>`, which identifies the signed-in person. API keys, set in `write_keys` and `read_keys`, remain the choice for machines. Adaeze should check the list for blanks before deploying, since an empty entry in `admin_groups` stops the gateway at boot.